**Stopping runaway scripts and checking what returns to the model**

Code written by a model can turn into a runaway script, so a Model Context Protocol (MCP) host should bound sandbox execution with a timeout and a memory limit. The console output also deserves attention, because it is what the model reads: the host should validate it and truncate it first, while remembering that truncation is not by itself a defense against exfiltration. In programmatic tool calling, or code mode, these two measures are called resource limits and output filtering.